**One line per dataset in a multi-domain Agent Skill**

To direct Claude to the right data file, the main `SKILL.md` instruction file of an Agent Skill can list each dataset on a single line, pairing its topics with a link:

```markdown
## Available datasets

**Finance**: Revenue, ARR, billing → See [reference/finance.md](reference/finance.md)
**Sales**: Opportunities, pipeline, accounts → See [reference/sales.md](reference/sales.md)
**Product**: API usage, features, adoption → See [reference/product.md](reference/product.md)
**Marketing**: Campaigns, attribution, email → See [reference/marketing.md](reference/marketing.md)
```

Here `SKILL.md` handles overview and navigation, while the detail sits in four domain files under `reference/`. This layout belongs to the example Skill `bigquery-skill/`, which illustrates domain-specific organization.